The Safety Cases API is the exception to the range filter syntax of the Claude Platform Compliance API. Its range filters use brackets, as in `updated_at[gte]`. The other endpoints write range filters with a dot, as in `created_at.gte`, and refuse the bracket form as an unknown query parameter with a 400 `invalid_request_error`. Array filters follow a separate convention and end in `[]`, for example `activity_types[]`.